The `admin` value of `organization_role` is what a service account needs before a Workload Identity Federation (WIF) rule with `oauth_scope: org:admin` can target it on Claude Platform. Two routes set the value: an interactive token, obtained from a person's own login, or the Claude Console. A federated token, which acts as a service account, cannot set it. That holds when creating an account, when updating one, and even when the account is already `admin`.